A homework-hints app once opted to keep all Claude traffic in the US, and the team no longer needs that. A developer tries `inference_geo: "global"` on a Claude Opus 5.6 request and receives a 400 error.

The workspace was migrated from the legacy opt-out to `allowed_inference_geos: ["us"]` and `default_inference_geo: "us"`, and a geo outside the allowed list is rejected. To get global routing, with its better performance and availability, two workspace settings must change: add `"global"` to `allowed_inference_geos`, and set `default_inference_geo` to `"global"`.

In the Claude Console, he opens `platform.claude.com/data-controls/residency` and selects the workspace. Under **Inference geo**, he includes global in the **Allowed** dropdown and picks it in the **Default** dropdown, then clicks **Save** and **Confirm**. Requests that omit `inference_geo` then fall back to `"global"`.